**Why a child organization may be missing from a usage report**

When a parent organization's token usage report lacks one of its child organizations, HIPAA readiness may be the cause: children with it enabled are excluded from the cross-organization results. A 400 error comes back in the case where the parent has children and all of them have HIPAA readiness turned on. Both behaviors belong to the Claude API's beta analytics endpoint `GET /v1/organizations/analytics/usage`, named Get Token Usage By Dimension.